The `assignment` column of the "M&A Diligence — Standard" schema, in the tabular-review skill of Anthropic's claude-for-legal repository, asks whether the target company can assign an agreement and what restrictions apply. It is a `classify` column with six options: `silent`, `consent_required`, `consent_not_unreasonably_withheld`, `freely_assignable`, `assignable_to_affiliates` and `non_assignable`.

```yaml
    - id: assignment
      label: "Assignment"
      type: classify
      options: [silent, consent_required, consent_not_unreasonably_withheld, freely_assignable, assignable_to_affiliates, non_assignable]
      prompt: "Can the target assign this agreement? What restrictions apply?"
```